**Copying the self-delegating research config for my Q&A bot: what do I change?**

*One question sometimes means reading twenty source files. Claude Managed Agents, Python.*

Change two things: disable dynamic workflows, and delete the `system` prompt sentence about starting a workflow run. In Claude Managed Agents (beta), a Q&A-style agent may delegate one question's reading to copies of itself through a `{"type": "self"}` roster entry:

```python
multiagent={"type": "multiagent_20261001",
            "subagents": {"type": "enabled", "predefined_agents": [{"type": "self"}]},
            "workflows": {"type": "disabled"}},
```

Two cases keep workflows on. One is a question that spans hundreds of documents. The other is a requested team of helpers or specialists, which has workflows on even when it works on one item at a time.